An e-commerce tool that writes product blurbs treats every failed Claude call the same way: it discards everything and moves on. Its developer wants one case handled differently. If a response came back but couldn't be read into the expected Rust type, the tool should still salvage the message ID for its records.

The Anthropic Rust SDK (in beta) reports that case as `CallError::Decode`, which it returns when a response doesn't match its type. Calling `unvalidated()` on the error gives optional access to the response, read one field at a time. Here the `id()` accessor is followed by `?` because that read can fail:

```rust
match client.messages().create(params).await {
    Ok(message) => println!("{}", message.id),
    Err(CallError::Decode(error)) => {
        eprintln!("{error}");
        if let Some(message) = error.unvalidated::<Message>() {
            println!("{}", message.id()?);
        }
    }
    Err(error) => return Err(error.into()),
}
```